Zero data retention (ZDR) doesn't extend to agents in Claude Managed Agents that authenticate to an MCP server with their own identity, unless they are self-hosted Managed Agents under Legacy ZDR. A session holds state, and its transcript is kept until you remove it. The feature in question is workload authorization grants, which the Claude API offers in beta, by request, under the header `managed-agents-2026-04-01`.